Claude Fable 5.1 charges 0.025x the input price for a prompt cache read, while its cache writes keep the standard multipliers. That ratio makes a keep-alive request cheap, since the request (sent with `max_tokens: 0` every 4 minutes) only re-reads the prefix to hold the 5-minute cache open. The extra charged for writing to the 1-hour cache ends up as the larger bill. Anthropic's tests found one exception: with 45-minute pauses, the keep-alive requests cost more than that write premium.